The settings of an `--add-dir` directory in Claude Code can't make a `headersHelper` command run. A `headersHelper` is a command whose JSON output Claude Code would normally send as HTTP headers for plugin archive downloads. When it is set in such a directory's settings, Claude Code ignores it, whether it sits on a marketplace `url` source or on an inline plugin entry, and sends only the `headers` listed in that file.